**Q: I run brand protection and I'm not a lawyer. Is anything different for me when I use the DMCA takedown skill in the IP Counsel plugin?**

One step is added. Under the `/ip-legal:takedown` skill, part of the ip-legal (IP Counsel) plugin in Anthropic's anthropics/claude-for-legal repository, non-lawyer users get a one-page brief for a conversation with an attorney before the gate clears. A gate is a checkpoint ahead of final output, so the brief arrives before that point is passed. The skill calls this particularly important for counter-notices, because they are the step before litigation. Whether you are a lawyer or a non-lawyer is recorded as your role in the `## Who's using this` section of the practice profile that the skill loads.